A study-helper app has a "deeper reasoning" switch that applies to the very next API request. When a student flips it while a calculator tool is running, nothing fails, yet the reply shows no reasoning and the prompt cache misses.

In the Claude API, a tool loop is one assistant turn, and a turn runs under one thinking setting. If `thinking` changes between a tool call and its result, the API raises no error. It serves that request with thinking off, and it can strip thinking blocks that would make the turn invalid. Cached messages miss as well.

The app should remember the student's choice, let the loop run until Claude gives its full response, and apply the new `thinking` value on the following turn. Because the failure is silent, the way to verify that Claude thought is to look for `thinking` blocks in the response.